A payment UI that the client controls and can fully customize, with card data kept isolated in secure iframes, is how the Xsolla AI Toolkit's Claude marketplace listing describes Xsolla Headless Checkout. The JavaScript SDK underneath it is `@xsolla/pay-station-sdk`. Within that plugin, integrating this checkout is the task of the skill called headless-checkout-integration, one of eight skills the toolkit includes.